**Where does "The test run was stopped." come from?**

*Going through Anthropic's Python async tool loop sample for Claude, I see that error string. What triggers it, and does the sample really run tests?*

It runs no real tests, since `run_tests` is a stand-in for a slow tool. A shared `threading.Event` named `stop` controls it:

```python
stop = threading.Event()

def run_tests(package: str) -> str:
    if stop.wait(timeout=10):
        raise RuntimeError("The test run was stopped.")
    # Real output is untrusted: escape its angle brackets.
    return f"{package}: 227 passed, 1 failed (test_login)"
```

The `stop.wait(timeout=10)` call plays the part of 10 seconds of work. When the event stays unset, the wait times out and the function returns its fixed summary. When the event gets set, the function raises that `RuntimeError`, which is how the background work can be stopped.